**Expired yesterday, still raised today**

An on-call engineer at a fintech company gets paged by a home-made monitor. It compares the end date of temporary Claude spending increases with the clock and has found one that ended hours ago while the higher cap is still showing.

That state is expected in List Effective Spend Limits, the Claude API endpoint `GET /v1/organizations/spend_limits/effective`. The `auto_raise` object describes an automatic raise of a member's own per-user limit. Its `expires_at` is an RFC 3339 datetime at which the raise expires, namely the start of the limit's next period. The limit keeps the raised amount until Anthropic reverts it some time later, so `expires_at` can be in the past.

The monitor should not treat a past `expires_at` as a fault or as proof that the lower cap is back. The endpoint covers Claude Enterprise organizations only, not Claude Console organizations.